A two-person IT team doesn't want to run another server or repackage device settings every time a department asks for a tweak to Claude.

For Claude Desktop on 3P, where inference goes through a third-party provider, they should evaluate the web-based Enterprise Admin Console first. It needs no server and no profile push for each change, and it provides SSO, SCIM, policies for each group, and Claude in Chrome.

The conditions matter. The inference connection applies to the whole organization, and users hold an Anthropic account for sign-in. The app needs `api.anthropic.com` at every launch; a device that can't reach it can't connect to the provider until it can. Sign-in also needs `claude.ai`, `hcaptcha.com`, and `*.hcaptcha.com`, so the team keeps all four open on the network.